**Locating a reported block in your request**

To match a binding-check report from the beta Messages API to a block in your own request, you need two indexes: one into the `messages` array you submitted and one into the `content` array of that message. The API supplies both in the notation its error messages use, `messages.{i}.content.{j}`. With the `thinking-binding-controls-2026-08-01` beta header set, each `input_transformations` entry gives this location in its `path` field.

```python
_, i, _, j = entry["path"].split(".")  # entry: one input_transformations item
print("message index", i, "content index", j)
```